`APIStatusError` is the Claude API Python SDK's class for non-2xx HTTP responses, and all of its subclasses carry a `.type` property. That property holds the error type string assigned by the API, such as `"rate_limit_error"`. With it, a handler can sort failures by type name and leave the numeric HTTP status aside. Other Claude SDKs expose the same string, with Java using `.errorType()` and Go using `.Type()`.

```python
try:
    msg = client.messages.create(...)
except anthropic.APIStatusError as e:
    print(e.type)
```